**The `oidc: client authentication private_key_jwt` log line**

After a restart with certificate client authentication (Claude Code v2.1.284 or later on the gateway server), the Claude apps gateway writes this kind of line to its boot log, showing the certificate's subject, SHA-1 thumbprint and expiry:

```text
[gateway] 2026-10-01T23:07:40.512Z info oidc: client authentication private_key_jwt; certificate CN=claude-gateway, SHA-1 thumbprint DE92821854EE8BAA1D98C758FAA04AABE80B9F57, expires Oct  1 23:07:31 2027 GMT
```

Compare the thumbprint with the one the identity provider (IdP) shows for the certificate you uploaded. Then have one developer sign in through the gateway to confirm that the IdP accepts it.